**Three advisor calls: the caching break-even**

Roughly three advisor calls per conversation is the break-even point for prompt caching on the advisor's side, by the estimate in Anthropic's computer-use-best-practices README. The README considers the `"5m"` default a fit for an agent loop on that basis. Tokens used by the advisor model, which the executor model consults for guidance, are billed apart from the executor's own. They can be tracked on the `[usage]` line printed each turn, where every advisor call adds a row. The config field that controls this caching is:

```
advisor_caching
```